**Q: I'm troubleshooting why a member can't use a connector tool in Claude Enterprise. What order should I check things in?**

For a member whose role is set to "Custom," follow the four layers in the order they are evaluated:

1. **Role grant.** Each connector or tool on a custom role is set to "Always allow," "Always ask," or "Blocked."
2. **Across the member's roles.** With more than one role, the most permissive grant for each tool applies.
3. **Organization-wide tool policy.** The per-tool policy under Organization settings > Connectors is compared with the grant, and the stricter one applies.
4. **The member's own setting.** They choose from whatever options that result leaves in their personal approval menu.

Claude Code adds Managed Settings policies as a further layer, and Claude Cowork adds a gate for write-capable tools.